Running everyday inference from a profile that holds a privileged scope such as `org:admin` would put administrative rights on each token used for those calls, since the `ant` CLI for the Claude API attaches a profile's whole OAuth scope set to all tokens minted from it. The recommended layout is two profiles: an unprivileged `default` for day-to-day model calls and a dedicated `admin` for privileged work. Choose between them with the `--profile` flag or the `ANTHROPIC_PROFILE` environment variable.